At a craft brewery, the developer of a tasting-note writer keeps one calendar entry titled "AWS Claude shutdown dates". A coworker points out that the entry doesn't say which AWS offering it means, and the answer changes where the dates should come from.

Claude Platform on AWS is operated by Anthropic, so the dates on Anthropic's model deprecations page cover it. If it has a different date for a model, the page states that date with the platform's name. Amazon Bedrock is partner-operated and sets its own retirement schedule, which means a model's lifecycle status and dates can differ there. For Bedrock, the references are the model tables for `bedrock-mantle` and `bedrock-runtime`.

Claude Sonnet 4.5 shows the gap: it was retired on Anthropic-operated platforms on November 30, 2026, yet is listed as available in deprecated form on Amazon Bedrock (`bedrock-runtime`).